A lab's IT administrator keeps an inventory of everything that staff add to Claude. A scientist has asked to link Claude with the team's Signals electronic notebook, and the administrator needs to write down what that addition contains and under what name.

The relevant entry is Revvity Signals AI in the Claude marketplace. Its Tools section is short, with a single item: the Revvity Signals AI Connector. The administrator's inventory needs one tool line for it.

Three similar names appear on the page and are worth keeping apart. Revvity Signals AI is the title of the listing. The Signals AI MCP Server is the server that the description credits with enabling natural-language interaction with experiments, compounds, sequences, materials and scientific results. The Revvity Signals AI Connector is the one name given under Tools.